Curious about what standing instructions sit behind Anthropic's own chat product, the maker of a hiking-route advisor has spent an evening asking Claude Opus 4.8 on claude.ai to recite them, pasting the fragments into a notes file.

There is a direct route. Those instructions are the system prompt, and the one that Claude Opus 4.8 uses on claude.ai and in the Claude apps is published. Its text can be read at https://platform.claude.com/docs/en/release-notes/system-prompts/overview#claude-opus-4-8, where the anchor at the end of the address points to this model's entry.

The scope matters when using it as a reference: it is the prompt for claude.ai and the Claude apps, and it belongs to Claude Opus 4.8, a legacy model that remains available. For behavioral differences and prompting patterns specific to this model, the developer can turn to a separate Claude Platform guide, "Prompting Claude Opus 4.8."